**What's a "vault" in Claude Managed Agents, and how does a session get to use what's in one?**

A vault holds credentials. It covers MCP servers, and it also covers non-MCP services such as CLIs, SDKs and direct API calls through `environment_variable` credentials.

You add a credential with the SDK method `client.beta.vaults.credentials.create`, which lives under the `beta` namespace. Vaults attach to sessions: list them in the session's `vault_ids`. The agent's `mcp_servers` array carries no auth at all.

With OAuth credentials, Anthropic refreshes the tokens automatically using the stored refresh token. An `environment_variable` credential is substituted at egress, so the sandbox sees only a placeholder unless a service sends the secret back.